One shortcut looked safe to the developer of a concert-setlist app: add `await` to every raw-response body read that sits inside an `async def`. The app is moving to the `anthropic` Python SDK 1.x, where `parse()`, `json()`, `text()` and `read()` are coroutines on async clients only.

The enclosing function alone does not settle the question, since a coroutine may be calling a sync client. Two signs do settle it: the `.with_raw_response` accessor hangs off `AsyncAnthropic` or another `Async*` platform client, or the `.with_raw_response...(...)` call is itself awaited.

```python
async def setlist_notes():
    raw = sync_client.messages.with_raw_response.create(...)
    first = raw.parse()          # sync client: no await

    raw = await async_client.messages.with_raw_response.create(...)
    second = await raw.parse()   # async client
```

Before adding an `await`, the developer also checks that the read is not already awaited, to avoid double-awaiting.